**Waiting on your code, or out of iterations?**

A Claude Messages API turn that involves tools can stop unfinished for two separate causes. In the first, Claude needs the application to execute one of its own tools and return the result, and the stop reason is always `tool_use`. In the second, the API has been running server tools such as web search in its sampling loop and has used up the iterations allowed for the request, 10 by default. Only this second cause is reported as `pause_turn`.